A lab manager watching subscription usage notices that a run already proved its first target, then aimed higher and stalled. He asks whether it will keep sending workers at the harder statement. In the `/math-proof:siege` skill of the math-proof plugin, the judge sub-agent may raise the goal to a more significant statement once the first is proved. If the first two waves of queries aimed at the raised goal bring it no nearer, the judge comes back to the proved goal at the next plan step. That step composes no queries except any verify queries (step-by-step checks of the written proof) that the audit rule still requires for the goal it returns to. The brief puts it as "one audit wave, then conclude". Coming back takes precedence over the rules that direct a wave at a stalled statement, since those apply only while it stays the goal.